Anthropic's CloudFormation template and Terraform file for Amazon S3 customer-owned storage, part of Enterprise Frontier Safeguards (EFS, a Claude Platform beta), set up the IAM roles for one encryption key. Neither file has a supported way to use another key. The procedure for switching a bucket to a different KMS key, which starts by deleting the External Storage registration, is meant for IAM roles created with your own tooling.